**When Claude Tag says too much or nothing**

Silence from Claude Tag in a channel most likely means it has not been turned on for that channel, so ask the person who manages Claude Tag to enable it there. Unwanted answers have a different likely cause. When Claude weighs in on messages that are none of its business, its job or role in the channel is probably unclear. Spell out that job in the channel instructions, the person-written rules Claude reads in each new thread.